Some decisions can't be reversed, which is why a team on Claude Models on Google Cloud (Anthropic managed) should settle its plan before configuring Enterprise Frontier Safeguards, a beta feature. With the plan made, the work follows a set order: the storage bucket and encryption key are added as cloud resources, the feature is then enabled for a workspace, and a check of the resulting setup comes last.